**What am I allowed to put in `event_deltas` on a Managed Agents stream? Any limits?**

Two values are accepted: `agent.message` and `agent.thinking`. The `event_deltas[]` query parameter opts a Claude Managed Agents stream connection in to live previews, and you repeat it once per event type to preview. A request can carry at most 100 values. Passing any other value, or exceeding 100, returns a 400 error that names `event_deltas`.

A valid Python call that requests both:

```python
stream = client.beta.sessions.events.stream(
    session_id=session.id,
    event_deltas=["agent.message", "agent.thinking"],
)
```

`agent.message` yields incremental text, while `agent.thinking` yields only an `event_start` signal with no deltas. In a shell, quote the URL or encode the brackets as `%5B%5D`, because bare `[]` is a glob pattern.